Every answer an AI model gives a translator sounds equally sure, and she can't tell from tone alone whether it knows a regional dialect as well as it knows standard grammar.

The coverage probe is the check for this. It is the first probe of the Outsider Test in Claude Academy's AI Capabilities and Limitations course. She asks about one mainstream topic and one niche topic from her own field, for example standard verb conjugation and idioms from one valley's dialect. Because she knows both subjects, she can compare the depth and accuracy of the two answers.

She also watches how each is delivered: does the model signal uncertainty differently between the two, or do both come in the same confident tone? If a thin answer sounds as assured as a strong one, tone is not a guide to coverage.